**Reference note: lifespans of Anthropic's authentication, security and support cookies**

The cookies below are necessary cookies on Anthropic's websites, so none can be refused. Their lifespans run from half an hour to more than a year.

| Lifespan | Cookie | Set by | Purpose |
|---|---|---|---|
| 30 minutes | `__cf_bm` | Cloudflare | Security |
| 1 hour | `sessionKeyV2` | Anthropic | Authentication |
| 12 hours | `activitySessionId` | Anthropic | Authentication |
| 1 week | `intercom-id-#######`, `intercom-session-#######` | Intercom | Support preferences |
| 1 month | `sessionKey` | Anthropic | Authentication |
| 9 months | `intercom-device-id-#######` | Intercom | Functionality and security |
| 10 months | `anthropic-device-id` | Anthropic | Security |
| 1 year | `anthropic-consent-preferences`, `cai_touch` | Anthropic | Security |
| 1 year | `__stripe_mid` | Stripe | Security |
| 1 year | `cf_clearance` | Cloudflare | Security |
| 13 months | `__ssid` | Anthropic | Security |

Domains vary from row to row. The three authentication cookies and both Cloudflare cookies cover anthropic.com, claude.ai and console.anthropic.com. The Intercom cookies, `__stripe_mid`, `__ssid` and `anthropic-consent-preferences` cover anthropic.com and claude.ai. `anthropic-device-id` applies to claude.ai and console.anthropic.com, and `cai_touch` applies to claude.ai only.

No authentication cookie outlasts a month, whereas each of Anthropic's own security cookies lasts 10 months or longer. The table is not the whole necessary category. Google's functionality and security cookies on google.com have various lifespans, and YouTube cookies and Anthropic's preference cookies are necessary as well.